**Q: How do I estimate cost for a migration run with the Claude Code Migration Kit?**

Show the arithmetic. The Claude Code Migration Kit README advises budgeting with a visible multiplication:

```
units of work × per-unit estimate
```

It adds "never a vibes number," meaning that a total picked by feel is not acceptable as a budget. Write down how many units of work the migration has and what you estimate each one costs, then multiply them where others can see both figures. If you are redesigning as you migrate, the unit of work is a module or subsystem rather than a file. The README gives this advice right after warning that a production-scale port can consume billions of input tokens inside two weeks.